Goodnotes, according to its Claude marketplace listing, creates custom vector graphics and illustrations from SVG code. The listing names four uses for these graphics: freeform drawings, icons, logos and artistic designs. Among the three tools that the Goodnotes listing provides, `draw_svg_image` is the one whose name refers to SVG.